**Q: Claude for Financial Advisors, prospect intake: which systems get searched? And what if none are hooked up?**

When you choose the connected-tools path, the prospect-intake skill has Claude check three kinds of system: the CRM (Redtail, Salesforce or Wealthbox), the firm's document store and email. Claude is told to search them in parallel, so one system coming back empty doesn't block reading the others. The one exception arises when two CRMs are connected. In that case Claude searches one CRM and asks you which is the book of record before touching the second, while the document store and email are searched as usual. If no CRM, document store or email is connected, the skill tells Claude to say so plainly and fall back to having you upload the files.